**Q: When is passing `api_key=` to the Anthropic Python client actually justified? I'm building with Claude Managed Agents locally and have `ANTHROPIC_AUTH_TOKEN` exported.**

Only when you must inject one specific key. In your situation it isn't needed, because a client built with no arguments resolves credentials from the environment: `ANTHROPIC_API_KEY`, `ANTHROPIC_AUTH_TOKEN`, or a profile from `ant auth login`. Your exported token is one of those three.

```python
import anthropic

# Preferred for local development
client = anthropic.Anthropic()

# Only when a particular key must be injected
client = anthropic.Anthropic(api_key="your-api-key")
```

For local development, use the first form and don't hardcode a key in the script. The same `client` then makes your Managed Agents calls, such as `client.beta.agents.create`.